# How to refuse a protected tool call so that Claude asks for sign-in

Lazy authentication lets a Claude connector run its public tools before sign-in and request OAuth only when a protected tool is called. These steps set up the refusal on your MCP server.

1. **Sort your tools.** Tools that act on the signed-in user's data are protected. The rest are public and callable by Claude before sign-in, so leave in that group only what is safe without an identity. Anthropic's example server leaves `list_products` public and protects `get_my_orders`.
2. **Detect the case.** Look for a `tools/call` request that names a protected tool and has no valid bearer token.
3. **Send status `401`** with a `WWW-Authenticate: Bearer` header. Its `resource_metadata` parameter must point at your protected resource metadata document, which lists the authorization server that issues tokens for your MCP endpoint.
4. **Consider adding `scope`.** This optional parameter names the minimum scopes your protected tools need, and Claude requests those during authorization. Without it, Claude asks for everything in your metadata's `scopes_supported`, plus `offline_access` when your authorization server metadata lists it. The result can be an over-broad consent prompt.
5. **Return before calling the MCP SDK.** Keep the check ahead of the SDK's `transport.handleRequest` call, even when the server uses stateful Streamable HTTP sessions.

A correct refusal looks like this:

```http
HTTP/1.1 401 Unauthorized
WWW-Authenticate: Bearer error="invalid_token", error_description="Authentication required for this tool", resource_metadata="https://example.com/.well-known/oauth-protected-resource/mcp", scope="orders:read"

{"error":"invalid_token","error_description":"Authentication required for this tool"}
```

Claude takes its signal from the status code and the header. The JSON body is advisory only.